Daniel maintains a route map for a courier firm's dispatchers. It works as a small card in the chat and also at a larger size, and he wants to state both explicitly in code so that Claude and his teammates know what the map handles.

In an MCP App, each view (one rendered instance of the app's UI in Claude) declares its display modes in its own script. With the MCP Apps SDK in TypeScript, Daniel passes the list as `availableDisplayModes` in the second argument of the `App` constructor. His map works in both modes, so he lists both:

```ts
import { App } from "@modelcontextprotocol/ext-apps";

const app = new App(
  { name: "example-app", version: "1.0.0" },
  { availableDisplayModes: ["inline", "fullscreen"] }
);
```

Here `inline` means the conversation, and `fullscreen` covers both the side panel and full screen on the web and in Claude Desktop.